**Does `scan_invalid_archive` mean the scanner disliked my plugin's text?**

*First time publishing through the Plugins API on Claude Platform. I've reread every file for anything objectionable and see nothing.*

No, the scan never got as far as checking what your files say. An `errored` content scan with `reason` `scan_invalid_archive` refused the version's archive or could not process it. Running the scan again does not help.

Fix the archive by changing the files, then store a new version. Causes include very repetitive content, and two paths that differ only in letter case, Unicode normalization, or trailing dots and spaces, such as `Read.md` and `read.md`; rename one of those. With the `ce-plugins-2026-09-01` beta, the value has hyphens in place of underscores.